**What `worker-classification` covers and what it leaves out**

The `worker-classification` skill in the employment-legal plugin of Anthropic's claude-for-legal repository classifies a proposed worker engagement as employee, independent contractor, agency temp or vendor. Its instructions draw explicit boundaries around that job.

| Topic | Within the skill | Outside the skill |
|---|---|---|
| Timing | An engagement that is proposed and has not started | Retroactive analysis of an existing relationship |
| Misclassification | Flagging gaps between the intended structure and the facts | Advice on remediation once misclassification has already occurred |
| Documents | A classification analysis | Drafting the contractor agreement or the statement of work (SOW) |
| Law | Applying tests found through verified current research | Stating the law for any jurisdiction on its own |
| Next step | Offering a decision tree | Choosing the branch, which is the lawyer's role |

The first two rows follow from one rule: the skill is prospective only. It looks ahead at an arrangement and does not look back at one that already exists or at the cleanup after a past error.

On the law, the requirement reaches every test, factor and carve-out, each of which must come from verified current research rather than from the skill itself.

The last row describes how a run ends. Claude is told to close with the next-steps decision tree defined under `## Outputs` in the plugin's CLAUDE.md and to customize it to what the skill just produced. Five default branches exist (draft the X, escalate, get more facts, watch and wait, something else), and they are "a starting point, not a lock-in." The lawyer picks among them.